Enterprise Frontier Safeguards (EFS) platform setup on Amazon Bedrock turns off both EFS and Enterprise Data Controls for the AWS account being set up, and this could end the account's zero data retention too. A company preparing to offer EFS to its end customers therefore should not choose an AWS account that has EFS for the company's own traffic, or one that has zero data retention.